An analyst covering early-stage biotech runs her weekly recap and finds that few companies disclosed their pre-money valuation. An average built on one or two deals would sit in a headline position on her slide.

In the S&P Global plugin's funding-digest skill, the top row of the slide holds four stat cards, which are large-number callouts. By default they show Total Raised, # Rounds, Avg Pre-Money Valuation and Largest Round.

The skill covers her case directly: if pre-money valuations are mostly undisclosed, a different metric is substituted. Its examples are Median Round Size and # New Unicorns, where a new unicorn is a company whose post-money valuation crosses $1B. Her slide keeps four cards, with one of those alternatives standing where Avg Pre-Money Valuation would have been.